**Worked example: reading a compaction in the Claude beta Messages API**

Consider a request to the beta Messages API that runs a server-side tool use loop with compaction on its default input-token trigger of 150,000 tokens. Compaction is a server-side request that summarizes the context being closed. Suppose that `usage.iterations`, the per-iteration token breakdown, contains three `message` entries followed by one `compaction` entry that reports a few thousand tokens.

**How large was the context that compaction closed?** It was at least 150,000 tokens. With an input-token trigger in effect, every `compaction` entry closes a context that had reached the threshold, whether that is the default or a configured figure. The context can be larger than the threshold, because the final iteration's output and tool results can push it past.

**Why does the `compaction` entry show so few tokens?** The entry measures the compaction operation itself and not the material that was compacted away. Its counts can be far smaller than the closed context. Anthropic's reference gives the case of a ~200k-token context whose compaction reports only a few thousand tokens.

**Which entry gives the context window size?** The third `message` entry does, since the size is calculated from the last entry of that type. The `compaction` entry sits at the end of this array, but it should not be used for the calculation even in that position. The three `message` entries, each a model sampling iteration, also show how tokens built up across the tool loop.

**Do the top-level totals cover the compaction?** They do not. The tokens of a `compaction` entry are not counted in the top-level `usage` fields.